A hospital discharge coordinator with twenty years of experience worries that her knowledge will count for little as software gets smarter. She asks what ability will matter most.

When Anthropic put a similar question to Seth Hain, SVP of R&D at Epic, he answered, "Openness to adapting." He said the people moving ahead in leaps and bounds are those exploring and quickly adapting to what the technology makes possible. He then described a medical record moving from the emergency department (ED) to the back office and on to the patient caring for themselves at home with follow-ups, a path with over a hundred handoffs between individuals. Someone who understands that and has spent time immersed in it, Hain said, will be able to guide these tools to create the next generation of software and capabilities.